**Filtering spend limits by several users: comma-separated IDs?**

*I'm building the query string by hand for the Claude Enterprise Spend Limits API.*

Use bracket notation instead. For a list parameter, repeat the parameter name followed by `[]` once for every value. Filtering on two users looks like this:

```text
user_ids[]=user_01AbCdEfGh&user_ids[]=user_01JkLmNoPq
```

A third user means a third `user_ids[]=` pair. The Claude Enterprise Spend Limits API writes its other list filters the same way, including `period[]`, `status[]`, and `actor_ids[]`. When you page through filtered results, send the same list values on each request, because cursors are bound to the filters that issued them.